The backend of a garden-layout planner collects Claude's whole response, then sends the reasoning notes and the planting plan to the browser together. To fill the gap, the developer rotates canned messages such as "Checking sunlight…", which have nothing to do with the user's plot.

That buffering is unnecessary. With thinking on the Claude API (the reasoning Claude does before it answers), a summary of the thinking can be shown progressively in a stream. The backend can forward the summary as it arrives and then forward the plan, the pattern in Anthropic's example "Streaming thinking summaries".

Two limits apply. The text is a summary written by a different model, not the raw thinking. And if `display` is `"omitted"`, no thinking text precedes the streamed answer: the plan can start sooner, but the full thinking is still billed.